Each time Aiko edits the prompt behind her company's support-ticket summarizer, she reads five outputs by eye and guesses whether they got better. She works with Claude on Amazon Bedrock and wants a more orderly way to judge her changes.

The Claude Academy course "Claude with Amazon Bedrock" has a part for this, named "Prompt evaluations". An evaluation, or eval, is a test of how well a prompt performs. The part begins with a lesson on prompt evaluation and continues with a typical eval workflow, generating test datasets and running the eval. Two lessons on grading follow: model-based grading and code-based grading.

Aiko can take the test dataset lesson to move past her five samples, then study both grading lessons. A quiz on prompt evaluations ends the part.